`claude self-hosted-agent-proxy run` starts Claude Code's self-hosted Agent Proxy, and it reports a bad Agent Proxy key differently depending on whether it has to download the proxy. When a download is needed, an expired or mistyped key makes it exit with status 78, the status for refusals that no restart fixes. A version that is no longer supported exits 78 in that situation too. When the proxy is already downloaded, a refused key appears as the `/readyz` health endpoint answering 503.